A data engineer named Omar asks Claude to update an ETL job starting from a feature branch he remembers creating. The session begins, then stops with "Unable to access your repository".

In Claude Code Projects (public beta), Claude runs each task in a thread, and a cloud thread clones its repositories into its own sandbox. The thread itself reports this message when that clone fails. Three things can cause it: GitHub rejected the clone, no repository was found under the name the project has for it, or the branch the thread was told to start from doesn't exist.

Omar should therefore check the branch and the repository name along with GitHub access. For an access problem, he clicks the button the message offers, if there is one. Afterward he asks Claude in the project conversation to start a new thread for the same job.